**Questions and answers on Anthropic's strategy for rolling out Claude Code**

*What overall approach does Anthropic recommend?*
In Chapter 03 of its guide "Scaling agentic coding across your organization," Anthropic says the most successful rollouts expand deliberately, building expertise and enthusiasm organically. The three steps are to start with power users, launch with a hackathon and scale through internal expertise.

*How does an organization learn which customizations it needs?*
The power users form a pilot group, and they spend time using Claude Code for common use cases. According to the guide, this is the best way to realize what customizations are useful, and to make sure the tool works well with the organization's codebase.

*How do pilot users find work to automate?*
They engage with development teams, DevOps engineers and technical leads to understand their pain points, looking for repetitive coding workflows that Claude Code can automate. Anthropic's examples include routine bug fixes, dependency updates, API client generation, code refactoring, documentation updates, test suite creation and boilerplate code generation.

*Why a hackathon and not a phased rollout?*
The guide's objection to a phased rollout is that it leaves teams waiting their turn. A kick-off hackathon unites the organization, and everyone learns together while pilot users act as mentors who share prompts and techniques. Anthropic says the result is network effects that accelerate adoption and organic learning.